**My Claude Managed Agents webhook router matches on `event.type`, and every single delivery falls through to the default branch. I'm subscribed to `session.status_idled` and sessions are definitely going idle. What am I missing?**

You are reading the wrong `type`. The webhook envelope has two fields with that name. The top-level one is just `"event"`, so it cannot tell one notification from another. The specific kind, such as `session.status_idled`, sits one level down in `data.type`, and that is the field to switch on.

In the Python SDK, `event` below is the parsed result of `client.beta.webhooks.unwrap()`, the beta call that verifies the signature:

```python
match event.data.type:
    case "session.status_idled":
        print("idle:", event.data.session_id)
    case "session.status_terminated":
        print("ended:", event.data.session_id)
```

Endpoint subscriptions in the Console use the same `data.type` values, so your branches should mirror what you subscribed to.